One way to check a SQL query that Claude generated is to execute it against the database and look at the rows that come back. In Python with SQLite and pandas (imported as `pd`), that takes a connection, a read and a close:

```python
conn = sqlite3.connect(DATABASE_PATH)
result = pd.read_sql_query(sql, conn)
conn.close()
```

`DATABASE_PATH` is the path of the SQLite file, and `sql` is the query taken from Claude's reply. The Claude Cookbook's September 23, 2024 guide to Text to SQL packages these steps, plus returning `result`, as a function called `run_sql(sql)`.